**The Wix connector in the Claude marketplace**

Wix is one of the listings in the Claude marketplace on claude.com. Its page carries an "Add to Claude" link, which opens in a new tab, and a one-line tagline: "Create a website or online store, get a domain, and manage it all on Wix". The tagline names three jobs, which are building a site or store, obtaining a domain, and managing the result on Wix.

The longer description on the listing gives two ways to arrive at a published site. In the first, the user has no site yet and creates what the listing calls "a professional website from a prompt". In the second, the user already has a site, built either with code or with another AI tool, and brings it to Wix. The listing says that such a site can be published "with reliable hosting and your own domain". A person who wrote a site by hand and a person who generated one with a different AI tool therefore fall under the same second route.

On speed and scope, the description closes with this sentence: "From a landing page to a full online business, Wix gets you online in minutes and helps you grow." That statement is the listing's own claim about Wix. It sets the range of projects at a landing page on one end and a full online business on the other, and it gives "minutes" as the time needed to get online.